**Choosing a legacy historical report in Zoom Contact Center**

Historical reports on a particular queue's agents need a queue ID in the path: `queues/{queueId}/agents/metrics`, operation `listQueueAgentMetric`. Agent reports by queue use `queues/agents/metrics` and the similarly named `listQueueAgentsMetrics`. Queue reports are at `queues/metrics` (`listHistoricalQueueMetric`), and detail reports are at `details/metrics` (`listHistoricalDetailMetric`). Each of the four is a GET request appended to `/contact_center/analytics/historical/`. The Zoom Contact Center API reference in the partner-built Zoom plugin (anthropics/knowledge-work-plugins) tags them "Reports(Legacy Reports)".